**Letting Claude fetch the current date and time**

To supply Claude with the current date and time in a Python application on Google Cloud's Vertex AI, a developer writes a short tool function that Claude can call. It imports `datetime`, accepts a format string that determines the appearance of the date, rejects an empty format, and returns `datetime.now()` passed through `strftime`:

```python
from datetime import datetime

def get_current_datetime(date_format="%Y-%m-%d %H:%M:%S"):
    if not date_format:
        raise ValueError("date_format cannot be empty")
    return datetime.now().strftime(date_format)
```

In this example the format argument is `date_format` and the function is named `get_current_datetime`.